Anthropic's "Zero Trust for AI agents" guide (May 27, 2026) presents a Zero Trust framework in three tiers, named Foundation, Advanced, and Optimized. The tiers are mapped to organizational maturity and risk tolerance. Anthropic defines Zero Trust itself as "trust nothing, verify everything, and assume breach has already occurred," and the tiered framework applies it to autonomous AI agents in the enterprise.